`user_input` is one of the read-only attributes under `tools.agent_toolset_20260401.configs.web_fetch.url_sources` in the `anthropic_beta_bedrock_agent` data source, the Anthropic Terraform provider's view of a Managed Agents agent on Amazon Bedrock. It states whether URLs in the text of user messages may be fetched by the web_fetch tool. When it is not set, the attribute is null, which allows those URLs.